SEP-2148, titled MCP Contributor Ladder, is a Process-type proposal for the Model Context Protocol (MCP) project, created on 2026-01-15 and now in Final status. It makes the case for a formal ladder of contributor roles because informal advancement creates inconsistency and opacity. The proposal names four benefits of formalizing the path. The ladder sets clear expectations for all parties, supplies a common vocabulary for discussing advancement, makes advancement decisions accountable, and lets contributors nominate themselves, which reduces gatekeeping. As a Final SEP, it is preserved as a historical record of the accepted design.